Storing and parsing every spreadsheet that staff upload to claude.ai sounds like too much work to the developer of a brewery's upload gate. The files are already tagged in Microsoft Purview, and the tag is all that her rule needs.

Inference hooks support this through sensitivity label checks. With **Check files** on in a Claude Enterprise organization, a `file` event fires for a covered file before it is stored. The file frame sent to the organization's AI security server holds the file's metadata and sensitivity labels. The server can allow or deny the upload by its Microsoft Purview sensitivity labels (MIP labels) while **Send file content**, the setting that would send the whole file, stays off.

File checks are in beta. They cover only some uploads on claude.ai, and not every way that content reaches Claude, so some labeled files can arrive unchecked.